**A follow-up answered with no second web search**

Two questions went to a Claude Agent SDK research agent in a Claude Cookbook example dated September 12, 2025, and just the first produced a `Using: WebSearch()` line in the activity log. The second, about Anthropic's products, logged no use of the built-in WebSearch tool in that run. It had been sent in the same conversation as the first, through the `continue_conversation=True` argument of the Python function `send_query()` from `research_agent.agent`.

```python
result1 = await send_query("What is Anthropic? Only do one websearch and be concise")
result2 = await send_query("What are some of their products?", continue_conversation=True)
```